GLBA / Reg P is the first federal overlay, or sector-specific federal regime, listed in the use-case-triage skill of Anthropic's claude-for-legal privacy-legal plugin. As the skill describes it, the regime covers financial account data and "nonpublic personal information" (NPI) about consumers, and it applies to financial institutions and their non-affiliated third parties. The skill states that it imposes substantive restrictions on sharing NPI for marketing, and that these stand separate from and on top of any state privacy-law exemption.